An analysis of 742 Jira tickets changed the way Anthropic's Legal team structures its intake. The method was to give Claude Cowork the recent queue and have it sort the work into categories and report where time is spent. Any department unsure of its first use case can try the same with its tickets, requests, email volume or other queue system. Anthropic's guide "Deploying Claude across your organization" recommends the exercise and notes that it is itself a Level 1 task, the stage at which Claude turns real work into a finished deliverable.